**Can everything for a Claude request be pulled from the root of the `anthropic` crate, as in `use anthropic::{Client, Model}`?**

The Claude API quickstart for the Anthropic Rust SDK imports just `Client` from the crate root. `MessageCreateParams`, `MessageParam` and `Model` come from the `anthropic::types::messages` module:

```rust
use anthropic::{
    Client,
    types::messages::{MessageCreateParams, MessageParam, Model},
};
```

Inside an async `main`, those types are used like this:

```rust
let client = Client::from_env()?;
let params = MessageCreateParams::builder()
    .model(Model::ClaudeOpus5_6)
    .max_tokens(1000)
    .messages([MessageParam::user("List three sorting algorithms.")])
    .build();
let message = client.messages().create(params).await?;

println!("{}", message.text());
```

The builder gets Claude Opus 5.6 from `.model(Model::ClaudeOpus5_6)` and its token limit from `.max_tokens(1000)`. Printing goes through `message.text()`, so this program has no loop over content blocks and imports no text block type.